**Q: New admin here. Two teams have their own workspaces, and I parked one team's files in the Default Workspace. Can the other team reach them?**

They can, if their organization role allows API access. Every such user, and every service account, can use the Default Workspace in addition to the workspaces you added them to. Being assigned to a team workspace doesn't take that away.

Files uploaded with the Claude Files API are accessible across their whole workspace, so the Default Workspace separates nothing among those users and accounts. For files that must stay apart, two things are required: keep them in their own workspace, and access them only with API keys scoped to that workspace.